**My chat history table keeps one JSON row per message. Do I load each into `MessageParam` using both `UnmarshalJSON` and `param.SetJSON`, like a full request?**

Leave out `UnmarshalJSON` here. That two-call recipe in the Anthropic Go SDK fits `MessageNewParams`, but a value that is itself a union, such as a single `MessageParam` or `ToolUnionParam`, needs only `param.SetJSON` (SDK v1.20.0 or later). Once `UnmarshalJSON` fills one of the union's variants, the SDK sends that variant and not your raw JSON, which defeats the purpose of attaching it.

```go
var msg anthropic.MessageParam
param.SetJSON(row, &msg) // row: the stored JSON for one message
messages = append(messages, msg)
```

Here `messages` is the `[]anthropic.MessageParam` that you pass in the next request.